**Q: When Claude prices raw stock with the quote-build skill from the Claude for Manufacturing plugin, I assume it allows for more than ends up in the finished part. Is that right?**

A: Yes. In the quote-build skill's cost buildup, the material line is quantity × price, plus a scrap allowance. The allowance is there because a plant buys more material than the finished part needs: some of it is cut away and some is ruined. Like every line in the buildup, the material line carries its source and its assumption. The skill's own sample quote reads "$6,100 is material at the price we paid on PO-8841 in June, plus 8% scrap allowance", where 8% is that example's figure.